The `data-consolidate` skill in Anthropic's Claude for Manufacturing plugin tells Claude to find the plant setup before anything else. Claude runs this command from the task's own folder and must never `cd` into the plugin:

```
python3 -I <this skill's folder>/../../shared/scripts/plant_setup.py find
```

Claude then does the script's `setup_page_first` step, reads the profile at `profile_path`, and reads any rate at `rates_path`, following `../../shared/replies.md`.